**Which events need special monitoring, by intervention type**

A device study watches for malfunction, migration or displacement, fracture or breakage, related infections, the need for removal or revision, and thrombosis or embolism tied to the device. A drug or biologic study watches for infusion reactions (hypersensitivity, cytokine release syndrome), toxicity to the heart, kidney, liver or nervous system, and hypersensitivity reactions such as anaphylaxis. Immunotherapy adds immune-related events (pneumonitis, colitis, hepatitis, endocrinopathies, dermatitis, neuropathies), and oncology interventions add tumor lysis syndrome. Anthropic's clinical trial protocol skill groups all of these under the name events of special interest.